**From header to client class in the PHP and Ruby SDKs**

Start from the header and the Anthropic client classes for Claude API version `2026-10-21` line up the same way in both languages:

- `x-api-key` comes from `Anthropic\Foundry\Client` in PHP and `Anthropic::FoundryClient` in Ruby.
- A bearer token that predates the upgrade comes from `Anthropic\Bedrock\MantleClient` and `Anthropic::BedrockMantleClient`.
- `Authorization: Bearer` is new for `Anthropic\Client` and `Anthropic::Client` (key argument or `ANTHROPIC_API_KEY`) and for `Anthropic\Aws\Client` and `Anthropic::AWSClient` (key argument or `ANTHROPIC_AWS_API_KEY`).

The key argument is `apiKey` in PHP and `api_key:` in Ruby.